**Q: I've been reading about Caylent Accelerate, and I assumed that agent-driven database migration only pays off on huge estates with thousands of stored procedures. Isn't that Caylent's own view?**

Caylent's team says the opposite. In Anthropic's case study on the company, the team commented on a smaller engagement, in which Caylent Accelerate, its agentic delivery system built on the Claude Agent SDK, migrated 257 Oracle objects for a software asset management company: "The economics hold whether the migration is large or small." That project took about 268 hours against a scope of roughly 1,486. For comparison, the flagship engagement for the software company Arborgold covered 2,500 SQL Server stored procedures and took about 220 hours instead of roughly 2,600. The statement about economics is Caylent's own claim.